Subagents are the Claude API latency lever for independent subtasks that an agent currently runs one after another. Placed side by side, they work in parallel, and each can be given its own model and its own effort setting. The price is potential extra cost, for two reasons: every subagent reads its own context, and requests sent together don't share a prompt cache.